Thirty days is how long a transcript lasts in a Claude Enterprise organization that has HIPAA readiness enabled, provided the session ran on the user's own machine. Without HIPAA readiness, the same transcript follows the organization's custom conversation retention period if a finite one exists, and otherwise the 6-year default. The Compliance API calls sessions of this kind, such as Cowork in Claude Desktop or Claude Code in the terminal, local sessions. Sessions in the cloud follow different rules.